**Ignoring a repository's own grants**

Repositories checked out on a Claude Code self-hosted runner (public beta, Team and Enterprise plans) get their `permissions.allow` and `additionalDirectories` honored unless the operator says otherwise. The runner can disregard both. From v2.1.319 it then disregards the repository's hooks as well, and from v2.1.339 also `model` and the `sandbox.*` keys that grant access, for instance `sandbox.network.allowedDomains`. To get this, set `--trust-workspace` or `SELF_HOSTED_RUNNER_TRUST_WORKSPACE` to `false`. Check any wrapper script or runner `command` hook: one that fails to pass along `CLAUDE_CODE_IGNORE_PERSISTED_TRUST` can reverse the setting.